The comps-analysis skill in the market-researcher plugin of Anthropic's financial-services repository lays out a six-step workflow for building a comparable company analysis, with a time estimate for each step. Setting up the structure takes 30 minutes, gathering data 60-90 minutes, building formulas 30 minutes, adding statistics 15 minutes, quality control 30 minutes and documentation 15 minutes. The steps are numbered in that order.